**Q: I set up telemetry on Claude apps gateway and I see token counts in our dashboards, but no logs or traces. Did I break something?**

Probably not. Claude apps gateway relays Claude Code usage telemetry to your own observability stack, and by default every destination you configure receives only metrics over the OpenTelemetry Protocol (OTLP). Those metrics carry token counts, the model, and the user's identity, which matches what you're seeing. Logs and traces are opt-in, and the choice is made separately for each destination. If you want them, enable them on the destination that should receive them; another destination can stay on metrics alone.